**`content` versus `source` for skill files in Terraform**

`content` holds text written directly in the Terraform configuration, while `source` holds the path of a file on disk and also works for binary files. Each `file` block of an `anthropic_skill` resource (Anthropic Terraform provider) sets `path`, the file's location within the skill, and exactly one of those two arguments.

```hcl
file {
  path    = "my-skill/notes.txt"
  content = "Use metric units."
}

file {
  path   = "my-skill/logo.png"
  source = "assets/logo.png"
}
```